An MCP server shows up twice in the Ruby definition of a Claude Managed Agents agent (a beta feature). Its URL and name are declared once under `mcp_servers`, and a second mention under `tools` refers back to it by that same name. No choice has to be made between MCP tools and built-in ones, as one array holds both. The entry that does the referring has the type `mcp_toolset`.

```ruby
agent = client.beta.agents.create(
  name: "GitHub Assistant",
  model: :"claude-opus-5-6",
  mcp_servers: [{type: "url", name: "github", url: "https://api.githubcopilot.com/mcp/"}],
  tools: [
    {
      type: "agent_toolset_20260401",
      default_config: {permission_policy: {type: "auto"}},
      configs: [
        {name: "web_fetch", enabled: false},
        {name: "web_search", enabled: false}
      ]
    },
    {type: "mcp_toolset", mcp_server_name: "github"}
  ]
)
```